**Validation of `plugins[i].source`**

An entry's `source` in `marketplace.json` tells Claude Code where to fetch that plugin. `claude plugin validate` reports these findings:

- `plugins.i.source: Invalid input` (Error): the value matches no type.
- `Invalid string: must start with "./"` (Error): a relative path lacks the prefix, unless it is `"."` or a bare name under `metadata.pluginRoot`. Before v2.1.285 this printed `Invalid input`.
- `Path contains ".."` (Error): the path escapes the marketplace root.
- `Local source "x" is or traverses a symlink, so <path> was not read` (Warning).

```json
{ "name": "my-plugin", "source": "./plugins/my-plugin" }
```